No single place exists for telling an MCP server's authorization server about your organization's agent grants, because it depends on the server. Look in its documentation or admin settings for how it accepts workload authorization grants, the Claude Managed Agents beta available by request on the Claude API. Two things get done there: your agents are given access, and the complete URL identifying your organization, the `issuer` from your `wag` credential, is registered.